**The Claude Code binary on our self-hosted runners is pinned. I figured that means plugin marketplaces can never update automatically. True?**

Not quite. You can allow marketplace updates while the binary stays pinned by setting this in the runner's environment:

```
FORCE_AUTOUPDATE_PLUGINS=1
```

When the value is `1`, plugin marketplaces auto-update even though the binary is pinned. The variable is unset by default, and it's one of the runner settings read from the environment only, so there's no command-line flag for it. The runner is the process that executes Claude Code cloud sessions on your hosts, and self-hosted environments are in public beta on Team and Enterprise plans.